**New to this. My Claude Tag gateway connection check failed and there are a lot of settings I could poke at. Where do I start?**

Start with reachability, before any token settings. The connection check in the **Connect a gateway** dialog of Claude Tag's Federated agent access needs Claude to reach your gateway's address from the internet over HTTPS. Confirm three things:

1. The host name resolves publicly.
2. The TLS certificate is valid.
3. The gateway isn't behind a VPN.

The dialog shows the same "The check didn't pass" message for every failed check, so an unreachable gateway looks the same as one that handles tokens wrongly. Once reachability is confirmed, move on to how the gateway answers the check's empty `POST` requests.